**How to Check Whether a European Office Can Access Claude**

A company with offices across Europe can confirm access to Claude by matching each office's country against Claude's supported locations.

1. Write down the country of every office, not just the city.
2. Find the country in one of the three groups below.
3. Treat each country separately, including very small states, which have their own entries.

*Western and Northern Europe (19 locations).* Claude is available in the United Kingdom and Ireland; in France, Belgium, the Netherlands, Luxembourg and Monaco; in Germany, Austria, Switzerland and Liechtenstein; in the Nordic countries Denmark, Finland, Iceland, Norway and Sweden; and in the Baltic states Estonia, Latvia and Lithuania.

*Southern Europe (16 locations).* Spain, Portugal and Andorra are covered, as are Italy, San Marino, Vatican City and Malta. Greece and the Republic of Cyprus are supported too. Toward the Balkans, the list includes Albania, Bosnia and Herzegovina, Croatia, Montenegro, North Macedonia, Serbia and Slovenia.

*Central and Eastern Europe (8 locations).* Staff can use Claude in Poland, Czechia (Czech Republic), Slovakia and Hungary, and in Romania, Bulgaria, Moldova and Ukraine.

As an example, consider a firm with offices in Dublin, Lisbon, Belgrade and Warsaw. The countries are Ireland, Portugal, Serbia and Poland. Ireland appears in the first group, Portugal and Serbia in the second, and Poland in the third, so all four offices sit in locations where Claude can be accessed.